A developer building a real-estate listing writer on Claude Platform on AWS hardens her key policy by adding a rule that checks the calling account. The key then refuses to attach to her workspace, and she considers deleting every condition until it works.

Only one condition should go. With customer-managed encryption keys (CMEK) on Claude Platform on AWS, Anthropic's calls to the key send only the source ARN, so an `aws:SourceAccount` condition makes attaching fail. She removes it from both service principal statements and keeps `aws:SourceArn`.

Next she confirms that the policy covers this workspace. If the key policy lists workspaces, this one has to be added to each list. If it lists none, the `aws:SourceArn` condition must match the workspace's ARN. A mismatch there is corrected, and the condition is not removed.